**Getting a Claude Agent SDK V2 session to close by itself**

A developer who wants a session to close automatically in the Claude Agent SDK V2 Session API gets that behavior from the way the session variable is declared. In TypeScript, the result of `unstable_v2_createSession()` is assigned in a declaration that begins with `await using`. The snippet below has no closing call after sending and streaming, because `await using` handles the close.

```typescript
await using session = unstable_v2_createSession({ model: 'sonnet' });
await session.send('Hello!');
for await (const msg of session.stream()) { /* ... */ }
```